# Review comments: a Mac onboarding guide for Claude Code

A teammate drafted these setup notes before Claude Code 2.1.353 (December 18, 2026). The comments below show where that release made them out of date.

```text
1. Run: claude plugin disable --all   (turns off every plugin)
2. At launch, read the hooks listed in the trust dialog
3. The project's .claude/settings.json decides disableAllHooks
4. After deleting an "always allow" site rule, restart
5. Animations frozen? Reinstall
```

**Line 1.** The note in parentheses is wrong. The command was changed to leave built-in plugins that are on by default untouched. Anyone who ran it on an earlier version and lost one can use `claude plugin enable cc-plugin-<name>@builtin`.

**Line 2.** The folder trust dialog no longer lists rules, hooks or settings files. It shows just the folder or repository being trusted, a single warning and a link to the docs.

**Line 3.** The order changed. In user settings, `disableAllHooks`, `disableSkillShellExecution` and `"skipWebFetchPreflight": false` win over the project's `.claude/settings.json`. Please add that they don't win over `settings.local.json`.

**Line 4.** Drop the restart for foreground sessions. There, a sandbox site's "always allow" ends as soon as its rule is deleted in `/permissions`.

**Line 5.** Check the Mac's Reduce Motion setting first. Since 2.1.353, most animations hold still while it is on, and turning off "Reduce motion" in `/config` brings them back.